**When local memory edits and remote changes meet in a self-hosted session**

A file that an agent edits in a memory store during a self-hosted Claude Managed Agents session changes first in a working copy on your infrastructure. It is uploaded at the next reconciliation, which also writes any remote changes to disk. These passes follow tool calls and occur no more than once every 15 seconds under the default setting. That 15-second value is the sync interval of `EnvironmentWorker`, the SDK worker available for this purpose in Python, TypeScript and Go.